**Q: I'm newer to advising and have an estate conversation with a family soon. What does Claude for Financial Advisors give me for that, and what does the document start with?**

Use the `estate-and-tax-brief` skill, which prepares a meeting-ready estate and tax brief for a household. The brief opens with what was discussed and actioned since the last meeting, as recorded in the CRM (the firm's client relationship system), which can be Wealthbox, Redtail or Salesforce. The skill also pulls in the household's estate plan. The Claude for Financial Advisors plugin is not investment, legal, or tax advice: Claude gathers and presents the information, while you exercise judgment and advise the family.